# Worked example: tracing a failed weather lookup, message by message

Follow one Claude API conversation with `claude-opus-5-6` and a client tool named `get_weather`. A client tool is one that your own code executes.

**Message 1, `user`.** The person asks about the weather in San Francisco.

**Message 2, `assistant`.** The model's reply has a `stop_reason` of `tool_use`, and its content includes this call:

```json
{
  "type": "tool_use",
  "id": "toolu_01A09q90qw90lq917835lq9",
  "name": "get_weather",
  "input": { "location": "San Francisco, CA", "unit": "celsius" }
}
```

**Message 3, `user`.** Your code calls the weather service and hits a network failure. The error text goes into `content`, and the `is_error` flag marks the result as a failure:

```json
{
  "role": "user",
  "content": [
    {
      "type": "tool_result",
      "tool_use_id": "toolu_01A09q90qw90lq917835lq9",
      "content": "ConnectionError: the weather service API is not available (HTTP 500)",
      "is_error": true
    }
  ]
}
```

The role on message 3 is `user`. Some APIs keep tool traffic apart or give it a dedicated `tool` or `function` role, but the Claude API carries it inside ordinary `user` and `assistant` messages. A message holds an array of `text`, `image`, `tool_use` and `tool_result` blocks. Whatever the client supplies, `tool_result` included, belongs to `user`. AI-generated content and `tool_use` belong to `assistant`.

**Message 4, `assistant`.** Two outcomes are possible. Claude can explain to the person that the weather service is unavailable and suggest trying later, or it can issue a fresh `tool_use` block for `get_weather`. The second outcome sends your code back to message 3, so the loop needs a cap on the number of retries it permits. The same `is_error: true` reply, and the same cap, apply when the call itself was invalid.